**`evals/mocks/tracker/create_issue.md`: a sample MCP mock**

`evals/mocks/tracker/create_issue.md` is the path for mocking a `create_issue` tool on an MCP server named `tracker` in a Claude Code plugin eval suite run by `claude plugin eval` (v2.1.269 or later). The version below checks the input Claude sends through its `expect:` frontmatter, then returns a confirmation that repeats the title using `{{input.title}}`.

```markdown
---
expect:
  title: string
  priority: [low, medium, high]
---

Created issue #4821: {{input.title}}
```